An MCP tunnel in Claude Enterprise protects traffic between Anthropic and the tunnel stack that an organization runs in its own network. Data for an MCP server call makes three hops. It first moves between the member's app and Anthropic through Anthropic's content delivery network (CDN), as every Claude request or response does. Next, the request crosses the CDN and reaches the organization's proxy over the tunnel client's connection. Finally, the proxy decrypts the request and forwards it along a route to the MCP server.